**Learning what is shared with Claude and steering users to safer use**

Guiding users toward safer AI usage goes together with understanding which data they share with Claude, spotting sensitive content and policy violations, and identifying threats and anomalous behavior. All four are covered by the Claude Compliance API integration from Palo Alto Networks. In a Claude Enterprise organization, the Primary Owner enables the Compliance API, an access key is created, and the Palo Alto Networks setup guide leads through the connection.